Before the survival period for a purchase agreement's representations and warranties ends, the legal team is prompted to confirm that no indemnification claims are pending. The reminder is attached to the rep survival expiry date, which appears among the upcoming milestones and deadlines in a post-closing status report. That list is headed "KEY DATES COMING UP" in the `--report` output of the integration-management skill, part of the corporate-legal plugin in Anthropic's claude-for-legal repository.